**Bypassing a refused temp path in Claude Code**

You can get past any temp directory failure at Claude Code startup on macOS or Linux without touching the rejected path: choose a directory under your own control, assign it to `CLAUDE_CODE_TMPDIR`, and relaunch. This is the fix to use when the existing `claude-<uid>` directory belongs to someone else. Claude Code rejects such a directory because a different user might have made it in advance, and it reports the case as `owned by uid` followed by the actual and expected IDs.